Anthropic's Sales and Product plugins for Claude Cowork are ready-made bundles of connectors and skills. The Sales plugin connects HubSpot, Close, Clay, ZoomInfo and Fireflies, plus Slack, and has skills for account research, call prep, pipeline reviews and competitive battle cards. The Product plugin connects Atlassian (Jira and Confluence), Linear, Notion and Slack, and has skills for feedback clustering, PRD writing, sprint updates and competitive teardowns.